Where to cut a long document is a real design decision when only parts of it will be sent to Claude. One option follows the document's headers and sections, another slices the text into equally sized portions, a third groups text by semantic meaning, and further strategies exist. Since every option trades some advantages for others, the choice has to be weighed against the application at hand. This choice is the chunking strategy of a Retrieval Augmented Generation (RAG) system.